**A nightly script that no longer starts in auto mode**

Dmitri runs a nightly job that calls Claude Code with `claude -p` through a third-party provider. He never specified how permissions should work. After an upgrade, the job stopped starting in auto mode, where a classifier decides on tool calls.

The cause is a change in Claude Code 2.1.302 (October 16, 2026). From that release, `claude -p` and Agent SDK sessions with no permission mode set started in `default` mode in three cases: on third-party providers, with telemetry off, or on a fresh install. Dmitri's job met the first condition.

Naming the mode on the command line keeps auto mode:

```
claude -p --permission-mode auto "Summarize yesterday's failing tests"
```

The change concerned only sessions that set no permission mode, so a teammate's Agent SDK session with telemetry off and no mode set is affected the same way.